**Calls available to a Zoom Contact Center web campaign**

Code that drives a Zoom Contact Center campaign on the web has eight methods to call. Two of them are waiting methods, `waitForInit()` and `waitForReady()`. Another pair, `endChat()` and `updateUserContext()`, is named for the chat and the user context, and `open()`, `close()`, `show()` and `hide()` complete the set. These belong to the Campaign SDK, according to the Contact Center Web Reference Map that ships with the Zoom plugin for Claude in Anthropic's knowledge-work-plugins repository.

```
waitForInit()
waitForReady()
endChat()
updateUserContext()
open()
close()
show()
hide()
```